`CLAUDE_CODE_ALT_SCREEN_FULL_REPAINT=1` tells Claude Code's fullscreen renderer, a research preview, to repaint every cell on every frame, which clears up stale text on screen. On Windows the variable has a narrow job. Claude Code already turns on full repaint there for background sessions and for agent view without any configuration, so the variable is needed only for an interactive fullscreen session that the user launched directly.